**The MCP Inspector development loop**

The MCP Inspector's recommended development workflow for a Model Context Protocol (MCP) server is a loop of four steps that alternates between the Inspector's command-line mode (CLI) and its browser-based web client:

1. Start with the CLI to confirm that the server starts and handshakes.
2. Move to the web client to explore the server.
3. Test the edge cases, such as invalid inputs and concurrent calls.
4. Lock the findings in with the CLI as an assertion in continuous integration (CI).

The CLI therefore handles both the first step and the last one.